**Reviewing a colleague's error handler for Compliance API project deletes. It looks at the status code first, then headers. Does the order matter?**

Yes, and the header check belongs first. When Delete project doesn't return 200 for a claude.ai project in the new projects experience, apply the first rule that matches:

1. The response has an `x-should-retry: false` header: don't repeat the call.
2. The call timed out or returned a 5xx: repeat it with backoff.
3. The response is a 429: wait at least `retry-after` seconds and then repeat, backing off if the 429 recurs.

A handler that branches on status first would retry a 503 even when that header says not to. The Compliance API's project endpoints are available only to Claude Enterprise organizations.